Buried in a meeting-transcription product is a file called `limits.json`, where an engineer typed in the context size and output ceiling for Claude Sonnet 5.5 by hand. The upload handler reads it to decide when a transcript is too long, and nobody remembers when the numbers were last checked.

The Models API on Claude Platform replaces that hand-kept file. It lets a program query the limits and capabilities of Claude Sonnet 5.5, identified on the Claude API as `claude-sonnet-5-5`, so the values come from the platform and not from someone's notes.

For reference, Claude Sonnet 5.5 has a 1M-token context window and a 128K-token max output on the synchronous Messages API. The engineer can have the service query the Models API at startup and feed the result to the upload handler.